JWT-SVIDs are the SPIFFE credential that Anthropic's Workload Identity Federation (WIF) takes in exchange for access to the Claude API. Each one is a signed JSON Web Token carrying a workload's SPIFFE identity, and the workload presents it to Anthropic's token-exchange endpoint to authenticate. SPIFFE's other format, the X.509-SVID, does not work at that endpoint, because WIF accepts JWT-SVIDs only.